To recover from failed turns, the author of a furniture-delivery scheduling bot keeps a second copy of every message in an array, then rebuilds the request by hand. The copy drifts out of step, and a van gets booked twice.

The beta tool runner in Anthropic's TypeScript SDK already tracks this state. A runner can be iterated only once, so looping over a consumed one again is not possible. Its `params` property, however, holds the conversation so far. Declare the variable with `let` and swap in a fresh runner:

```typescript
let runner = client.beta.messages.toolRunner({
  model: "claude-opus-5-6",
  max_tokens: 64000,
  tools: [bookVan],
  messages: [{ role: "user", content: "Deliver the sofa on Friday." }],
  stream: true,
});

// after a failed turn:
runner = client.beta.messages.toolRunner({ ...runner.params });
```

Tool calls that already finished are part of that history and do not execute again. The failed turn was never appended, so it is simply sent once more. Put a cap on consecutive retries.